**Q: I coded my client to expect a 201 when a plugin is created. Is that right, and what do the IDs in the response look like?**

Expect HTTP 200. A successful call to Create Plugin (`POST /v1/organizations/plugins`), in the Plugins API for Claude Enterprise organizations, returns that status with the Plugin object as the body. These ID fields come from an example response:

```json
{
  "id": "plugin_01JyHfbRkZvD1gW7oTqXc3Ne",
  "latest_version_id": "pluginver_01KaZmQpRsTuVwXyZ2b4c6d8",
  "marketplace_id": "marketplace_01HxQ3v9KpZ2mTn8RwLc4Ys7",
  "served_version_id": "pluginver_01K9wPcHd4Rm2Tx8Vq6Ln3Sb"
}
```

Here the Plugin's own `id` starts with `plugin_`, both version IDs start with `pluginver_`, and the plugin marketplace's ID starts with `marketplace_`.